**We push Claude Code managed settings to our laptops. Once a dev signs in to our Enterprise Admin Console org, do all of those get wiped out?**

No, many of the computer's managed settings keep working while the developer is signed in. The ones that persist include cloud credentials, proxy variables in `env`, model names, hooks, required versions, managed MCP servers, plugins, the default permission mode, `agent`, and `skillOverrides`.

Check the default permission mode in particular. It can be `bypassPermissions`, and it stays that way unless you turn on **Disable bypass permissions mode** on the console's **Capabilities** page. Version matters too: before Claude Code 2.1.337, the default permission mode, `agent`, and `skillOverrides` stop applying at sign-in.